**What a tool use request costs on the Claude API**

Tool use is the Claude API feature in which a request describes tools that the model can call. Its price has up to three components:

1. All input tokens sent to the model, including those in the `tools` parameter.
2. The output tokens that the model generates.
3. Usage-based charges for server-side tools. Web search, for instance, charges per search performed.

A request with only client-side tools is priced like any other Claude API request, so the third component does not arise. Server-side tools can add charges depending on how they are used.

The extra tokens have identifiable origins. Tool names, descriptions and schemas in `tools` count. So do `tool_use` content blocks, which appear in both requests and responses, and `tool_result` content blocks, which appear in requests.

One contribution is not written by the developer. Whenever a request uses `tools`, the API automatically includes a special system prompt that enables tool use, and its tokens are added to the normal input and output tokens to give the total cost. The size varies with the model and with `tool_choice`, where `auto` and `none` share one count, and `any` and `tool` share another. With `auto` or `none`, the prompt is 285 tokens on Claude Opus 5.6 and Claude Sonnet 5.6, and 286 tokens on Claude Opus 5.5 and Claude Sonnet 5.5.

These counts assume at least one tool. A request that provides no `tools` and has a tool choice of `none` uses 0 additional system prompt tokens.